**Telling a key outage from a bad token on a TypeScript MCP server**

A failure to fetch the authorization server's keys says nothing about the token, so the TypeScript Model Context Protocol (MCP) authorization example (protocol version 2026-07-28) lets it surface as a 500. It does so by rethrowing `jose` errors coded `ERR_JWKS_TIMEOUT`, `ERR_JWKS_INVALID` or `ERR_JOSE_GENERIC`. Other `jose` errors are treated as an invalid token. The reason this works lies in `requireBearerAuth`, which sends 500 for every exception except the following one, which it turns into a 401:

```typescript
import { OAuthError, OAuthErrorCode } from "@modelcontextprotocol/server";

throw new OAuthError(OAuthErrorCode.InvalidToken, "Invalid access token");
```